A finishing operator pulls an anodized panel off the line because, in his words, the "surface looks wrong." He has no measurement and no spec to point to, and the inspector wonders whether to record the comment at all.

The nonconformance report (NCR) contract in the claude-for-manufacturing plugin says to capture it as observed and flag it. The required boolean `is_subjective` keeps an opinion labelled as one, because no measurable requirement was cited:

```yaml
condition_found: "surface looks wrong"
is_subjective: true
```

The flag is there for the skill that reads the record next. `ncr-writeup` emits the NCR and `root-cause-capa` consumes it. `root-cause-capa` cannot run a computed pattern check against a subjective finding, and it needs to know that before trying. The inspector keeps the operator's wording and sets the flag to true.